### The `.data` attribute of an events listing

`.data` is the attribute that holds the events on the object returned by `client.beta.sessions.events.list(session_id=session.id)`, the Python call for polling a Claude Managed Agents session. Every item has a `type`, such as `agent.message` or `session.status_idle`, and an `id`. Looping over the attribute prints one line per event with those two values:

```python
events = client.beta.sessions.events.list(session_id=session.id)
for event in events.data:
    print(f"{event.type}: {event.id}")
```